An HR researcher wants to cite a study as a clean portrait of what employees do with AI on the job. Before she writes "workplace use" in her paper, she checks the limitations of Anthropic's May 2026 Claude Cowork usage study. The sample covered use among external organizations, not individuals, which points toward work. Some of the sampled sessions were personal, though. Personal assistance, hobbies and companionship-style conversations together made up roughly 5% of sessions, and Anthropic says the sample doesn't purely represent workplace activity for that reason. An accurate citation would describe the figures as Cowork sessions sampled from organizations between May 11 and 31, 2026, and mention that roughly 5% of them were personal, non-work use.